An Azure architect at a manufacturer wants analysts to reach the company's Foundry resource straight from the Claude Office add-in, with no keys handed out. The claude-for-msft-365-install plugin calls this keyless direct Foundry access, selected by `gateway_auth_source=entra` together with `azure_resource_name`. It has three requirements.

First, the company's Entra app gets a delegated permission: *API permissions* → *Azure Cognitive Services* → Delegated → `user_impersonation`, followed by admin consent for the tenant. Second, the add-in manifest sets:

```
entra_scope=https://cognitiveservices.azure.com/.default
```

Third, each user is granted the **Cognitive Services User** role on the Foundry resource, through Azure Portal → resource → *Access control (IAM)*.

She skips *Expose an API* and does not set `accessTokenAcceptedVersion`, because the token is audienced to Azure's `https://cognitiveservices.azure.com`, not to the company's own app.